**Displaying a Bundle's repositories in an admin tool**

An internal dashboard that shows which repositories a Claude Tag Bundle lists needs a single request and no paging logic. Both lists, write access and read-only, arrive together, each already in case-insensitive Unicode code point order. Expect an entry's text to change after someone renames a repository or a GitHub organization, since names reflect GitHub at request time. The request to use is Get Bundle Repositories in the Claude Tag API, which is in beta and restricted to Claude Enterprise organizations.